Finding and answering leads is the subject of two partner statements Anthropic published about Claude for Small Business. For outbound work, an owner describes their buyers a single time and receives a ranked prospect list plus outreach drafts awaiting approval; the statement credits Apollo's GTM (go-to-market) engine. For inbound work, a voicemail or chat message left after hours becomes a qualified lead by morning, with a reply already drafted. That claim is made for RingCentral, and the statement says it applies to every RingCentral customer.